**Q: When does /demand-intake in Anthropic's claude-for-legal repo ask the extra strategy questions instead of just the basics?**

The /demand-intake skill in the litigation-legal plugin always asks eight core questions and adds its strategic block when any one of four conditions holds:

- The demand type is `cease-desist`, `breach-cure`, `employment-separation` or `preservation`.
- The dollar value of the desired outcome is at or above the medium-severity band in the risk calibration of your practice CLAUDE.md.
- The counterparty is a customer, competitor or frequent adversary according to the landscape in that same CLAUDE.md.
- You ran the skill with `--full`.

One match is enough. The practice file lives at `~/.claude/plugins/config/claude-for-legal/litigation-legal/CLAUDE.md`.